Marisol runs a small ceramics studio, and her website was built in Framer. She already spends part of her day chatting with Claude, and she wonders whether she can change the site from that same conversation.

The Framer plugin is made for this. It is listed in the Claude marketplace on claude.com, where the listing describes it as a way to "Design, update, and publish websites with Framer." With it, she can design, update and publish Framer websites from her chat with Claude. The listing page has an "Add to Claude" button. Once her Framer account is connected and she has shared a link to her project, she describes the change she wants in the chat.